To show Claude how a support conversation should ideally go, a developer on the Claude API writes exchanges that mirror that ideal and places them in the prompt. Such an exchange may demonstrate a rule the assistant must respect, known as a guardrail, or it may include a tool call. Anthropic's customer support agent guidance refers to these as sample "good" interactions and asks that they represent the customer experience the business wants.